# The Claude Academy course catalog

Claude Academy lists its courses at academy.claude.com/courses. They cover three subjects: working with AI, building with Claude, and the Model Context Protocol (MCP). The catalog sorts them into five groups, titled "Start your journey", "Learn the products", "Become AI fluent", "AI Fluency, for your world" and "Build with the API".

"Start your journey" comes first and holds five courses. Every one of them has a single quiz and carries a completion badge. Claude 101 has 13 lessons and takes 2.5 hr. Claude Code 101 has 12 lessons over 1.5 hr. Introduction to Claude Cowork runs to 14 lessons and Introduction to Claude Tag to 11, and both are listed at 2.5 hr. Claude Platform 101 packs 13 lessons into 1.5 hr. Taken together, the five add up to 63 lessons and 10.5 hr.

Individual courses get longer in "Become AI fluent". "AI Fluency: Framework and foundations" is listed at 4 hr for 14 lessons, and "AI capabilities and limitations" at 3.5 hr for 13 lessons. Each of the two has one quiz and a completion badge.

The largest single commitment by listed duration sits in "Build with the API". "Building with the Claude API" takes 9 hr, spread across 67 lessons and 8 quizzes, and it offers a completion badge. That one course is only 1.5 hr shorter than the whole "Start your journey" group.